**Q: I'm new to Enterprise Frontier Safeguards on Amazon Bedrock, and my team holds the S3 bucket. I'm worried something will need our review and just sit there. How do we get alerted?**

Set up S3 event notifications on the bucket for two prefixes:

- `review-cases/`
- `review-notices/`

Under Enterprise Frontier Safeguards (EFS), whoever holds an end customer's bucket and KMS key also reviews the Safety Cases for that customer, which in your setup is your team. Notifications on both prefixes are how you make sure that no Safety Case goes unnoticed, so add them while you create the bucket. If an end customer holds their own bucket and key, they are the reviewer, and the notifications are part of their setup instead.